A backend developer is handed forty scanner findings and an old C parsing module that his team would like in a safer language. Writing every fix by hand would take up his month.

Anthropic's article "Preparing your security program for AI-accelerated offense" describes patch generation as a shortcut. When static application security testing (SAST) or a scanner produces a finding, a frontier model can usually propose a patch for it. Anthropic warns that this does not remove the need for review. It changes the developer's job from "understand the bug and write a fix" to "verify a proposed fix is correct," and the latter is faster.

The same approach applies to memory-safe migration. Anthropic says LLMs can port a self-contained C module to Rust with tests, and a reviewer can validate the equivalence rather than writing the whole thing from scratch.